"Drift Check" is the fifth and last step of the Virtual Agent 5-Minute Runbook in the Zoom plugin, found in the partner-built folder of anthropics/knowledge-work-plugins. One of its items is validating a difference in naming. The docs use the name `Virtual Agent`, while the samples use `Virtual Assistant` or `LiveSDK`. The runbook asks developers to validate the docs naming against the sample naming.